A demand letter marked as a settlement communication is not protected merely because of that marking, in the view of one skill in Anthropic's claude-for-legal repository; conduct and context are what make the protection attach. Claude is therefore instructed to look into the rule governing the forum (FRE 408 if federal, otherwise the state equivalent), note any label the letter carries, and separately give an initial read on whether its substance really amounts to a compromise discussion. The instruction appears in the litigation-legal plugin's `/demand-received` skill.